**What's the minimum I need in the resource entry for a Managed Agents memory store? And if I leave out `access`, it's read-only by default, right?**

It is the opposite: the default is `"read_write"`, which lets the agent create, edit and delete files under the store's mount. In Claude Managed Agents (memory stores are in public beta), a session's `memory_store` entry has two required fields: `type`, set to `"memory_store"`, and `memory_store_id`, a `memstore_...` ID. The `access` field is optional and takes either `"read_write"` or `"read_only"`. If the store holds shared reference material, ask for read-only access explicitly, as in this Python call:

```python
session = client.beta.sessions.create(
    agent=agent.id,
    environment_id=environment.id,
    resources=[
        {
            "type": "memory_store",
            "memory_store_id": store.id,
            "access": "read_only",
        }
    ],
)
```